A score that rises with no visible explanation has two weaknesses: nobody can attribute the gain, and it may fail to generalize. For that reason, when choosing an eval on which to hill-climb (iteratively improve) a Claude-powered app, favor one that leaves evidence behind. A trace of tool calls or an artifact the agent wrote and later reused shows how the win happened. An eval offering that evidence has an inspectable mechanism.